**Q: Which storage and project tools work with Claude via Zapier? And can it make webhook calls?**

Under "Files and tasks," the Zapier connector's listing in the Claude marketplace names ten apps: Google Sheets, Airtable, Notion, Google Drive, OneDrive, Dropbox, Asana, Trello, ClickUp and monday.com. Webhook calls are supported too. Using Webhooks by Zapier, Claude can make GET or POST requests, which are the two HTTP methods the listing names. Both the file and task apps and the webhook requests fall under the listing's "Do it now" jobs, the one-off actions you ask Claude to take from a chat.